**"Claude couldn't check your Slack workspace right now." Am I blocked from using Claude?**

That notice doesn't say you were refused. In a channel shared across workspaces in a Slack Enterprise Grid, Claude Tag checks which workspaces the sender belongs to before acting on a request, and this notice means it couldn't finish checking yours. Only you can see it. Try your mention again in a moment.

Should the notice keep repeating, ask an admin of your workspace. If the Claude app isn't installed for the entire Slack organization, a Slack Org Owner or Org Admin should install it across the Grid. Once the fix has worked, your next mention won't get the notice.